The job-post-builder skill, part of Anthropic's Small Business plugin in the GitHub repository anthropics/knowledge-work-plugins, uses a single rule for documents that a user already owns. That rule governs three phases of the skill's work: Phase 3, which produces the job post, Phase 4, which produces the interview guide, and Phase 5, which produces the offer letter. If Phase 2 turned up an existing version of any of these, the skill directs Claude to treat that document as the structural template.